**Q: Skills in the Elastic plugin for Claude. Names?**

The marketplace listing for the Elastic plugin for Claude shows these six skills:

- `cloud-onboarding`
- `cloud-provisioning`
- `elasticsearch-anomaly-detection`
- `elasticsearch-anomaly-detection-explainer`
- `elasticsearch-cluster-health`
- `elasticsearch-esql`

Two of them start with `cloud-` and deal with Elastic Cloud: one onboards an organization, and the other provisions and operates infrastructure. The four that start with `elasticsearch-` cover creating and managing ML anomaly detection jobs, explaining anomaly detection scores, diagnosing a cluster that is not green, and writing and running queries in ES|QL, the Elasticsearch Query Language.